What does this Skill do, and when should it be used? An Agent Skill has to answer both questions clearly in the place Claude consults when it determines whether the current task calls for triggering the Skill. That place is the Skill's metadata, made up of its `name` and `description`. Because the trigger decision draws on them, these two fields deserve particular care from the author during iteration.